**I'm drafting help text for our "Sign in with Claude" button. Should it explain to users which of their Claude organizations to choose?**

You can skip that, provided the request is a pure sign-in. In this beta feature, a request with no `connection_type` and only sign-in scopes (`openid`, `email`, `profile`, `offline_access`) needs no organization, so the approval page never asks for one. Have your developers omit `connection_type`, `connection_auth_target`, and `user_profile_id`, since sign-in uses none of them.

Every other kind of request does need one of the person's Claude organizations. Linked billing is an example. Separately, the app's **Who can link** setting can still limit sign-in to members of your organization.